On his first week at a bond desk, a junior analyst wants to run a portfolio check on three holdings and see the effect of rates rising by one percentage point. He is unsure what to type after the command name.

The `/review-fi-portfolio` command in the partner-built LSEG Financial Analytics Plugin, found in Anthropic's anthropics/financial-services repository, declares this argument hint:

```
<ISIN1,ISIN2,...> [scenario e.g. +100bp]
```

The first part is a comma-separated list of bond identifiers. The part in square brackets is an optional rate scenario, written in basis points (bp), where 100bp is one percentage point. With his own identifiers in place of the placeholders, he types:

```
/review-fi-portfolio ISIN1,ISIN2,ISIN3 +100bp
```

If he leaves the scenario off, the command defaults to its standard grid of rate shifts.